A lab technician wants a desktop tool that runs a conversion program on instrument files and deletes the leftovers, without a prompt at every step. A teammate built one with Claude and shared it.

For an artifact installed as an app in Claude Desktop (beta), this calls for the permission named "Full access to this computer." It lets the app run any program and read, change, or delete files without asking each time. It also covers the other permissions (notifications, keyboard shortcuts, floating over other windows, and a menu bar item or system tray icon) unless the technician or the organization turned them off.

The technician should select "Allow" only if she trusts everyone who wrote the app, because Anthropic doesn't review apps before installation. On Team plans, full access is off by default until an admin enables it.